**Long-lived child processes and scroll position in Claude Code mods**

A Claude Code mod that needs to know whether the fullscreen transcript has been scrolled away from its bottom uses `view.isScrolledBack`. A mod that needs to keep hold of a child process that lives for a long time uses `$.process.open`. Both needs were met in one release, version 2.1.336, which shipped on December 3, 2026.